**I assumed the 5-minute cache is always the cheaper option on the Claude API, since its writes cost less. Our users occasionally wander off mid-session, but surely that doesn't change much?**

It can reverse the result. Anthropic measured prompt caching on a 20-issue triage job with Claude Sonnet 5.5, inserting pauses of 6 to 32 minutes before a random share of turns. When 10% of turns were paused, the 5-minute setting cost 54% more than the 1-hour setting, with the three runs spanning 36% to 73% more. At 5% of turns paused, it cost 5% more on average, from 2% less to 12% more. That smaller gap is within run-to-run variation, and the pauses in that draw happened to fall on small cached prefixes.